**Profile linked** is the confirmation Anthropic's Verification Portal gives after an end customer links a Claude Platform user profile to their Anthropic organization. The customer remains in the portal at that point. From there they can look through the programs available to their organization, such as the Cyber Verification Program where it's offered to them, and apply.